A requester does not have to stay present once a task is underway, since Claude continues on its own. If the work is happening in a channel, its other members can contribute missing context or change the plan, and because the whole exchange remains in one thread, a colleague can take over later. The signs that Claude Tag has begun are a reaction on the request message and a brief note saying it has started.